**What is Ocean Depths in Anthropic's skills repo?**

Ocean Depths is a visual theme that belongs to the theme-factory skill in Anthropic's `anthropics/skills` GitHub repository. Skills are folders of instructions, scripts and resources that Claude loads dynamically to improve performance on specialized tasks. The theme is defined in one Markdown file, `skills/theme-factory/themes/ocean-depths.md`, which describes it as "A professional and calming maritime theme that evokes the serenity of deep ocean waters." Below that description, the file gives a color palette, a pair of fonts and a short list of the kinds of content that the theme suits best.